**`BetaManagedAgentsMemoryView`**

`BetaManagedAgentsMemoryView` is a setting in the beta Memories API for Claude Managed Agents memory stores that determines whether a `memory` or `memory_version` in the response includes its `content`. It has two values:

```
BetaManagedAgentsMemoryView = "basic" or "full"
```

The default is `full` on retrieve operations and `basic` on list, create and update operations. With `full`, list operations return at most 20 items per page.